A translation agency's developer writes Python and needs one call to clear a finished client-job Slack channel from Claude, plus something to log. The Claude Tag API (beta, Claude Enterprise organizations only) offers a delete method. With an Enterprise Admin API key in `ANTHROPIC_API_KEY`, the Python SDK call takes the channel's `slch_` ID:

```python
client = anthropic.Anthropic()

deleted = client.beta.organization.claude_tag.slack_channels.delete(
    "slch_011CZkZmRt4vNq8sHbYw2KdX"
)

print(deleted.slack_channel_id)
```

A `slack_channel_deleted` object confirms the removal, with the same ID in both `slack_channel_id` and `id`:

```json
{
  "type": "slack_channel_deleted",
  "slack_channel_id": "slch_011CZkZmRt4vNq8sHbYw2KdX",
  "id": "slch_011CZkZmRt4vNq8sHbYw2KdX"
}
```

This permanently deletes the channel's configuration, sessions, memory, routines, and artifacts from Claude Tag. The API usually refuses while Claude is on in the channel, so the developer sets `enabled` to `false` beforehand and exports any transcripts to keep.